**Routing an MCP tunnel to a server over HTTPS**

Switching a route's scheme from `http://` to `https://` is not the only change required in a Claude Enterprise MCP tunnel. The proxy (`mcp-proxy`) also needs one of two settings, `include_system_cas` or a `ca_file` that is mounted. Whichever scheme you use, write a host and a port and stop there. An address such as `https://docs-mcp.example.corp:8443/mcp` breaks the rule by carrying a path, while `https://docs-mcp.example.corp:8443` fits. This address is the route's internal URL, and its required shape is `scheme://host:port`.